**I've got a regular Claude Console organization for API work. I can use the Plugins API to check a marketplace zip from there, right?**

You can't. The Plugins API is available to Claude Enterprise organizations only, and that includes Validate Plugin Marketplace Archive (`POST /v1/organizations/plugin_marketplaces/validate_archive`), the endpoint that checks whether a zipped plugin marketplace would synchronize into claude.ai. Claude Platform organizations, the ones managed in Claude Console, do not have access to it.

There is a second exclusion: organizations with HIPAA readiness enabled cannot use the Plugins API either. An eligible Claude Enterprise organization calls the endpoint with an Admin API key that carries the `read:plugins` or `write:plugins` scope.